If every row of a settlement reconciliation is off by exactly the processor's fee, a gross sale from the processor's report has been set against the net bank deposit in the ledger. The fix is to use the processor's net payout, gross minus fees, on the processor side. Anthropic's small-business plugin states the point in its month-end-prep skill as "Compare net to net, or every line looks broken."